**Is a mixed-vendor pipeline compatible with Claude's preserved thinking? A non-Claude model writes some of our assistant turns.**

Yes, on two conditions. First, each non-Claude turn must be appended after the existing history as an ordinary assistant message, holding `text` and `tool_use` content and no `thinking` blocks. Second, nothing earlier in the conversation may change. When both hold, the earlier thinking blocks stay valid on the Claude API, because the prefix check that models such as Claude Fable 5.1 run asks only whether the conversation before each block is unchanged, and an appended turn leaves that intact. Splicing the outside turn into the middle of the history, or rewriting earlier messages to suit the other vendor, falls outside these conditions.